**Q: Is there a way to get Claude to point to the exact spot in my document that an answer came from?**

Yes. The Claude API has a feature for this called citations. You give Claude one or more source documents in your request, and with citations turned on, Claude references the specific parts of those documents that it relied on. Your users can then see exactly where each piece of information in the answer originated.

Suppose you send Claude a PDF about Earth and ask how the atmosphere formed. With citations, the claims in the reply are tied back to the passages in that PDF that support them, so a reader has more than a bare paragraph of explanation to go on.